**The performance-report skill: purpose, inputs and layout**

Anthropic's knowledge-work-plugins repository on GitHub includes a Marketing plugin, designed primarily for Cowork, Anthropic's agentic desktop application, and also usable in Claude Code. One of its skills, performance-report, builds a marketing performance report that contains key metrics, trend analysis, wins and misses, and prioritized optimization recommendations. It is intended for three situations: wrapping up a campaign, preparing weekly, monthly or quarterly channel summaries for stakeholders, and translating data into an executive summary with priorities for the next period.

The skill is triggered by the `/performance-report` command, whose argument hint is `<time period or campaign>`. It is also triggered when a user asks for a marketing report, a performance analysis, campaign results or a metrics summary.

Five inputs shape the report. Three are the report type, the time period and the data source. The other two are optional: a comparison period (the prior period or year-over-year, which supplies trend context) and a stakeholder audience, which decides between an executive summary style and a detailed analyst view.

The report type is one of five. A campaign report covers one specific campaign. A channel report covers one channel, such as email, social, paid or SEO. Content performance looks at how content pieces are doing. An overall marketing report is a cross-channel summary on a weekly, monthly or quarterly basis. A custom report has a scope that the user defines.

The report structure opens with seven sections in this order: Executive Summary, Key Metrics Dashboard, Trend Analysis, What Worked, What Needs Improvement, Insights and Observations, and Recommendations.